# The `/ramp` Skill and the Supervising Professor Compared

The `/ramp` skill in the legal-clinic plugin, part of Anthropic's claude-for-legal repository, teaches new law clinic students from the handbook, filing guides and local rules that the professor uploaded at setup. Its instructions name three things it does not do, and those limits mark out the division of labor below.

| Matter | The `/ramp` skill | The professor |
|---|---|---|
| Orientation | Covers procedures and tools | Covers judgment, strategy, and what is learned only by watching someone good do the work |
| Readiness | Does not certify a student as ready | Decides when a student takes a real case |
| Review of work | Reminds the student what gets reviewed before it goes out, and how | Sets the supervision model at setup |

On orientation, the skill is no substitute for the professor's own session. A student who finishes it knows how cases are tracked and which command to use, but strategy and judgment remain the professor's subjects.

Substantive law is the limit that does not fit the table. The skill describes what it offers as "Practice-area *orientation*, not a doctrinal course." A housing clinic student may encounter the habitability defense in a practice exercise without being taught the doctrine behind it.

Completing the practice exercises also confers no status. Whether and when a student moves from a fake client to a real one is the professor's call.

The supervision row shows where the two roles meet. The verification habits in Part 4 of the walkthrough finish with a supervision reminder, and its content follows the supervision style set in CLAUDE.md, the configuration file holding the clinic's profile.